Instructors at a language school keep asking the IT desk the same thing after Claude refuses a request: what did I do wrong, and who can fix it? The developer of the school's checking service wonders where each half of the answer belongs.

With Inference hooks, a Claude Enterprise feature, her service is the AI security server, and its reply is a small JSON verdict. Approval looks like this:

```json
{"action": "allow"}
```

A deny verdict carries the per-request explanation in its `deny_reason` field, such as a note that next week's exam questions are off limits. The blocked-by-policy message shows that reason first. After it comes a standing message that administrators configure, which is the place for a contact name or a route for requesting an exception. If administrators have configured none, a built-in default directs the instructor to contact them.